**`DELETE /v1/messages/batches/{message_batch_id}`**

`DELETE /v1/messages/batches/{message_batch_id}` deletes a Message Batch in the Claude API's beta Message Batches API. The batch to delete is identified by the `message_batch_id` segment of the path. The path is the same one used to retrieve a single batch, but the HTTP method is DELETE instead of GET.

```
DELETE /v1/messages/batches/{message_batch_id}
```